`access_token` is the field that carries a customer's token in a sandbox credentials file for Linked billing (Claude Platform OAuth, beta). That token is an OAuth credential that can bill only the linked customer. The JSON file has two more fields: `type`, set to `"oauth_token"`, and `expires_at`, the token's expiry time. In Python, the body is built like this:

```python
body = {"type": "oauth_token", "access_token": token, "expires_at": expires_at}
```

The file is named `<profile>.json` and has mode `0600`. It lives in a `credentials` directory with mode `0700`, directly under the config directory.